Producing a first-time coverage report on a company, known in equity research as an initiation report, can be split into five stages: researching the company, building a financial model, analyzing valuation, generating charts and assembling the final report. That 5-task sequence is the structure of initiating-coverage, a skill for institutional-quality initiation reports that Anthropic publishes inside the equity-research vertical plugin of its GitHub repository anthropics/financial-services.